**I'm new here. Can Claude show me scientific results that I can actually poke around in, or do I only get text descriptions?**

You can explore them directly with the interactive viewers in Claude Science, which you turn on in Claude. A viewer displays a scientific result beside your chat, and you can ask Claude about what you see. The viewers cover single-cell maps, gene expression, proteins, molecules, genome tracks and animations.

To open one, add Claude Science, start a chat on a computer, and select a result in Claude's answer. The computer matters: on a phone or tablet you see only a picture of the result or its text. On a Team or Enterprise plan, **Artifacts** has to be on, which an Owner can check in **Organization settings > Artifacts**.